**Folder-level REVIEW.md in `/code-review`**

The `/code-review` command in Claude Code received folder-level REVIEW.md support in version 2.1.334, released on December 1, 2026. With it, a local review also follows the REVIEW.md files found in folders above a committed change. The support was described for local reviews and for committed changes, so those are the conditions under which a folder's REVIEW.md is picked up.